A build engineer named Tomasz wrote a parser that takes the first line of Claude Code's streamed output and reads the model name from it. It worked until a teammate configured a hook that runs when a session starts. Now the first line is something else and the parser crashes.

In a non-interactive `claude -p` run with `--output-format stream-json`, the session metadata event `system/init` is first only when no startup events come before it. Claude Code has two kinds. `plugin_install` events appear when the environment variable `CLAUDE_CODE_SYNC_PLUGIN_INSTALL` is set. `hook_started`, `hook_progress`, and `hook_response` events appear while a configured `SessionStart` or `Setup` hook runs, and they stream as the hook produces them.

Tomasz should make the parser read past these events until `system/init` arrives, instead of treating line one as the metadata.